**Helper, pipe or virtual device? A decision guide for the Zoom Video SDK for Linux**

Step 3, "Subscribe & Use", of the three-step pattern in the partner-built Zoom plugin's SDK architecture guide offers three routes. The choice depends on whose media is involved and where it comes from.

**Is it your own stream, and do you want to switch it on or off?** Use Pattern A, Helpers. Ask the SDK object for the helper that matches the medium and call it directly:

```cpp
IZoomVideoSDKAudioHelper* audio = video_sdk_obj->getAudioHelper();
audio->startAudio();
audio->muteAudio(true);
```

For video, `getVideoHelper()` provides `startVideo()` and `stopVideo()`. For screen sharing, `getShareHelper()` provides `startShare()` and `stopShare()`.

**Does the media belong to another participant?** Use Pattern B, Pipes. To capture someone's raw video, write a class that implements `IZoomVideoSDKRawDataPipeDelegate` and overrides `onRawDataFrameReceived(YUVRawDataI420* data)`, where each frame can be saved or processed. Subscribe an instance of it to `user->GetVideoPipe()` at a resolution such as `ZoomVideoSDKResolution_720P`. The guide places that subscription inside `onUserJoin` or `onUserVideoStatusChanged`, callbacks that supply the user object.

**Is your program supplying custom audio or video?** Use Pattern C, Virtual Devices. The devices are set on the session context before joining, and the data is sent from their start-send callbacks through the sender objects stored at initialization:

```cpp
audio_sender_->Send(data, len, sampleRate);
video_sender_->sendVideoFrame(y, u, v, w, h, 0, rotation);
```

The first call sends audio from a virtual mic, and the second sends a frame from a virtual video source.